Empty labels clutter the activity feed of a climbing gym's gear-tracking assistant: now and then a line shows the reasoning tag with nothing after it. The developer also wants lookups and ordinary sentences tagged differently in the feed.

A Claude API response in a tool loop with thinking can hold three kinds of content block. `thinking` carries Claude's reasoning, `text` carries its visible words, and `tool_use` carries a request to run a tool. Anthropic's Python tutorial on `claude-opus-5-6` sorts them with `match block.type`:

```python
for block in response.content:
    match block.type:
        case "thinking" if block.thinking:
            print(f"[thinking] {block.thinking}")
        case "tool_use":
            print(f"[tool_use] {block.input['id']}")
        case "text":
            print(f"[text] {block.text}")
```

The guard `if block.thinking` keeps thinking blocks without text from printing. It affects the display only. The history still receives `response.content` whole, because the API returns a 400 error for edited or rebuilt thinking blocks.